The study-plan skill (`/law-student:study-plan`) in Anthropic's claude-for-legal Law Student plugin begins building a schedule by calculating weeks-to-exam from today's date. That number selects one of two modes. Normal mode applies when the exam is 4 or more weeks away, and cram mode applies when the exam is less than 4 weeks away.